Kiosks in a garden-center chain talk to a plant-care agent on a self-hosted Claude Managed Agents server. Staff never open the server's console, so a developer drafts a reverse-proxy rule to hide it.

A server setting makes that rule unnecessary. `console.serve` determines whether the server serves the console at all. Its default is `true`, so the console is served until someone changes the value:

```yaml
console:
  serve: false
```

These lines belong in the YAML settings file, which is `compose.config.yaml` on Docker Compose and the `server.config` value of the server Helm chart on Kubernetes. The matching environment variable is `CMA_CONSOLE__SERVE`. On Docker Compose, `docker compose restart cma-server` applies the edited file. The developer then confirms that `docker compose ps cma-server` shows `healthy`, because the restart succeeds even when the server can't start.